**Q: Am I right that the tasks I made with /schedule in the Claude Code CLI count as routines now?**

Yes. With the launch of routines on April 14, 2026, tasks created with `/schedule` in the Claude Code CLI became scheduled routines. A routine is a Claude Code automation configured once, and the scheduled kind takes a prompt and a cadence, then runs on that schedule. The cadences Anthropic named are hourly, nightly and weekly. Its example prompt for a scheduled routine was:

```
Every night at 2am: pull the top bug from Linear, attempt a fix, and open a draft PR.
```

Routines launched as a research preview and run on Claude Code's web infrastructure.